**A caterer needs the menu quote now**

A catering company's PHP site has an agent that prices event menus and sometimes pauses to consult a second model. When a client is on the phone, staff want to cut that wait short without stopping everything else.

In Claude Managed Agents (beta), the second model is the advisor, and each consultation has its own thread named `anthropic.advisor`. What a `user.interrupt` event does depends on its target:

- With the advisor thread's `session_thread_id`, it abandons only that consultation. The field is `sessionThreadID` in PHP, `sessionThreadId` in Java, and `SessionThreadID` in C# and Go.
- At session level, it terminates the advisor thread with no advice delivered.

The targeted form suits this site. A failed or interrupted consultation never fails the agent's turn: the agent receives a generic notice that the consultation failed and continues. Amazon Bedrock doesn't offer advisor models.